The listener is deployed at a warranty-letter drafting vendor: a small service waits at a public URL to receive notifications from Anthropic. The last step is telling Claude Platform about that URL, and the call comes back as 403.

The vendor offers Enterprise Frontier Safeguards (EFS) to its customers, and the failing call is the registration of a webhook endpoint. A 403 and a 404 on that registration are handled the same way, in two stages. The developer first compares the response with the organization webhook errors that Anthropic documents and sees whether one of them accounts for it. If none explains the error, the developer asks the vendor's Anthropic account team.